**Managing Claude Code background sessions without opening agent view**

Scripts, and people who would rather stay at the shell prompt than open agent view, can control Claude Code background sessions through commands such as `claude attach` and `claude stop`. These commands need a way to pick out one session. You can find the value in two places: the output of `claude --bg` when it starts the session, and the directory names inside `~/.claude/jobs/`, where each session has a directory. That value is the session's short ID.